**`task_budget.remaining` supplies what the server cannot recall**

`task_budget.remaining` is the number a client gives the Claude API so that a token countdown picks up mid-course. It belongs to task budgets, a beta feature (header `task-budgets-2026-03-13`) that gives Claude an advisory token allowance for a whole agentic loop. The field matters when the application's own code summarizes or rewrites the message history between requests, because the server has no memory of what was spent before that rewrite. Sent on the next request, `remaining` continues the countdown. Left out, it defaults to `total`, and the count starts over.